A technical writer new to Claude Code keeps getting confused in team chats. One colleague says he works "in the desktop app," another says her work runs "on the dev box," and the writer assumes these are competing answers to the same question.

They answer two different questions. Claude Code distinguishes the execution environment from the interface. The execution environment is the machine where Claude edits files and runs commands. The interface is the place where a person sends Claude prompts and watches its work, for example the terminal or the desktop app. So the first colleague named his interface, and the second named her execution environment. The two can be combined: in an SSH session, a person types prompts in the desktop app while the edits and commands happen on a remote machine.